Two administrators at different companies, one on the Start usage tier and one on Scale, open the Claude Console **Rate limits** page for their Claude Platform on AWS organizations. The badge they find is identical, so it can't be used to work out which tier an organization is on. For all organizations on this platform, that badge reads **Custom tier**.